Audience and scope checks on the MCP server are the only barrier against a token that Keycloak issues to an agent lacking a role. In a realm for self-hosted Claude Managed Agents, a missing role doesn't make Keycloak withhold the token. For that reason, the realm setup includes a step outside Keycloak: the administrator has the MCP server's owner set up the server so that these checks are in place.